**A coworker said I can search back through a long Claude Code conversation with the slash key. Is that true?**

Your coworker is right, with one condition: the slash search works in transcript mode. Claude Code 2.1.83 added transcript search, and the sequence is short. Press `Ctrl+O` to enter transcript mode, press `/` to search, and then use `n` and `N` to step through the matches. The feature was new in 2.1.83, so check that you are on that version or a later one, and remember to switch to transcript mode with `Ctrl+O` before you press `/`.